**How to get campaign data into Claude and an Excel dashboard back out**

1. **Collect broadly, and skip the cleanup.** Claude handles messy data, including mixed formats, inconsistent naming and incomplete fields. Upload the files as they are. Your effort is better spent gathering comprehensive information from several channels than on making the formatting perfect.

2. **Upload the files.** Click the (+) button in the chat bar to browse your files, or drag and drop them into the chat box area. An XLSX file of campaign data is one example of what to upload.

3. **Name the deliverables.** Tell Claude to analyze the data and to create an Excel dashboard and a Word document.

4. **Ask for decisions as well as history.** State explicitly that you need actionable recommendations for next quarter, not just a historical summary. Ask Claude for the patterns and opportunities in the data: what is working, what is not, and where resources should move. Two sentences such as these set the direction: "Create a dashboard and analysis report. I need to know what to do differently next quarter."

5. **Download and open the spreadsheet.** The preview in the chat shows basic table structure. The actual Excel file contains working formulas, formatting, color-coded cells and typography that may not appear in chat.

6. **Request changes after that review.** Look at the full sheet with its formatting intact first, and then tell Claude what to adjust.